**Q: I freed space after a full disk and I'm about to bring my self-hosted Claude Managed Agents Compose stack back up from my everyday terminal. Any setup needed?**

Yes, prepare that terminal first. Clear these variables:

```bash
unset ANTHROPIC_BASE_URL ANTHROPIC_API_KEY ANTHROPIC_AUTH_TOKEN
```

If they stay set, Docker Compose hands their values to your server, and the server uses them for model calls.

When the stack has extra Compose files, `COMPOSE_FILE` must name all of them, with `docker-compose.yml` and any `docker-compose.override.yml` included. For example:

```bash
export COMPOSE_FILE=docker-compose.yml:docker-compose.egress.yml
```

A stack with a custom project name also needs that name exported as `COMPOSE_PROJECT_NAME`.